**`CLAUDE_CODE_EXPERIMENTAL_MCP_EVENTS`**

`CLAUDE_CODE_EXPERIMENTAL_MCP_EVENTS` turns on MCP events, the public beta feature in Claude Code v2.1.345 or later that lets Claude subscribe to events from a Model Context Protocol server. Set it in the shell when starting Claude Code.

On macOS, Linux, or WSL:

```bash
CLAUDE_CODE_EXPERIMENTAL_MCP_EVENTS=1 claude
```

In Windows PowerShell:

```powershell
$env:CLAUDE_CODE_EXPERIMENTAL_MCP_EVENTS = "1"
claude
```

Should Claude still have no tool for events although every requirement is met, set `CLAUDE_CODE_EXPERIMENTAL_CODE_MODE` to `0` as well, which keeps Code Mode off, and begin a new session.